A lab manager is asked to line up resources so her protein engineers can start designing small binders with Claude Code. She needs to know what hardware to find and whose help to book.

The guide for Binder Gauntlet, the skill in Anthropic's `anthropics/life-sciences` marketplace, names two needs beyond scientific expertise. The first is GPU compute that the users control. One GPU machine is enough for the first run, and scaling out later calls for a Kubernetes namespace or a Slurm partition with GPUs. The second is a person who can install the tools, namely open-source structure-prediction and design programs, either on the machine or in a container image. She can therefore begin with a single GPU machine and one capable installer, and leave the cluster question until the group wants to scale out.